**Signed in through the Console and unable to use Claude Code cloud sessions**

Someone signed in to Claude Code with a Console sign-in who tries to use a cloud session can be stopped by `Cloud sessions aren't available with this Console sign-in. They need a claude.ai sign-in.` A shorter message, `Cloud sessions need a claude.ai sign-in`, points to the same requirement. In each case the type of login is the obstacle, and the one that cloud sessions in Claude Code require is a claude.ai sign-in.